# Worked Example: Playing an MP3 Through a Zoom Virtual Mic

Suppose a developer has `input.mp3` and wants participants in a Zoom Video SDK session on Windows to hear it. This walkthrough follows the "Send Raw Audio" example from the Zoom plugin in anthropics/knowledge-work-plugins, where a `VirtualMic` object acts as a software microphone.

**Convert the file.** The SDK takes PCM, meaning uncompressed audio samples, so FFmpeg turns the MP3 into a raw file:

```cmd
ffmpeg -i input.mp3 -f s16le -ar 32000 -ac 1 output.pcm
```

Had the recording been a WAV file, only the input name would change, to `input.wav`. Each of the three flags fixes one property of the output. With `-f s16le`, samples are written as 16-bit signed little-endian PCM. The `-ar 32000` flag sets the required 32000 Hz sample rate, and `-ac 1` produces a single mono channel.

**Hand the file to the microphone.** Supplying a file is an optional step in the registration code, and it comes before the microphone is set as the audio source. The example uses the name `audio.pcm`, so the developer passes whatever name the converted file has:

```cpp
VirtualMic* virtualMic = new VirtualMic();
virtualMic->SetAudioFile("audio.pcm");
ZoomVideoSDKErrors err = audioHelper->setExternalAudioSource(virtualMic);
```

Here `audioHelper` is the `IZoomVideoSDKAudioHelper*` returned by `sdk->getAudioHelper()`.

**Work out the chunk size.** Audio goes to `IZoomVideoSDKAudioSender::send()` in 20 ms pieces. Multiplying 32000 samples per second by 0.02 seconds gives 640 samples, and at two bytes per 16-bit mono sample each piece of the file is 1280 bytes.